Getting up to speed before meetings, answering investment questions, performing diligence on opportunities and streamlining deal work are grouped in one Claude Marketplace listing under the heading "Prepare for critical decisions." The listing that makes these claims is the one for Rogo, a Claude-powered finance research platform offered through the Marketplace.